**Pointing a gateway upstream at a role in account 222222222222**

Suppose Amazon Bedrock access lives in AWS account 222222222222 under a role called `claude-gateway-bedrock`, and that role's trust policy requires an external ID. A Claude apps gateway running Claude Code v2.1.281 or later reaches it with the entry below. The empty `auth` leaves the gateway on its own role, used just for STS calls. Omit the last line if the trust policy asks for no external ID. The cross-account details go under `assume_role`.

```yaml
upstreams:
  - name: bedrock-isolated
    provider: bedrock
    region: us-east-1
    auth: {}
    assume_role:
      role_arn: arn:aws:iam::222222222222:role/claude-gateway-bedrock
      external_id: ${BEDROCK_ROLE_EXTERNAL_ID}
```